Kwame sets up laptops for new hires at a web agency. Half the team manages JavaScript packages with npm and the other half uses yarn, and he needs a setup step that gives both groups PHP code intelligence in Claude Code.

The team uses php-lsp, a plugin from Anthropic's `claude-plugins-official` repository. It relies on Intelephense, a PHP language server, which is installed globally through either package manager. With npm, the command is:

```bash
npm install -g intelephense
```

With yarn, the command is:

```bash
yarn global add intelephense
```

Kwame puts both commands in his checklist and tells each new hire to run whichever fits their tools. The install matters because php-lsp needs `intelephense` on the `PATH`. Once it is there and the plugin is enabled, Claude Code can use go-to-definition, find references, hover information, and diagnostics in PHP files.